Who looks after the notes that a community radio station's playlist agent keeps for each show? The station runs the agent's tools on a single studio server, with several sessions on the same disk, and the volunteer admin needs to know which parts are his.

With Claude Managed Agents self-hosted sandboxes, ownership of a memory store is divided. Anthropic hosts the store and its version history. The SDK worker (`EnvironmentWorker` in Python, TypeScript or Go) downloads a working copy to `/mnt/memory/<store-name>/` and syncs it on an interval. That copy is the station's for the session's duration, so file permissions and isolation between sessions sharing the filesystem are the admin's responsibility.

The `ant` CLI worker does not mount memory stores. Self-hosted sessions cannot use them on Claude Platform on AWS or on Claude Models on Google Cloud (Anthropic managed).